Whether a mid-task pause helps or hurts depends on who is present. With a person following along, as in pair programming, a quick "go ahead" or "continue" restarts the work and the pause suits the setting. A complex asynchronous job gains little from that exchange, and stopping there falls short of the model's full long-horizon capability. Claude Fable 5.1 sometimes pauses this way, saying "Next, I'll …" or asking "Shall I apply this?", unless the prompt nudges it to finish first.